"No extra cost", the default cost limit in the `/claude-api latency-optimize` workflow, applies to a Claude application's total cost per task, not to each change. A paid lever, meaning a latency change that adds cost, can therefore be tried when it is paired with savings that could bring the total back to today's cost or lower. A smaller model and fewer output tokens are examples of such savings. The pairing counts only if its measured total stays within the limit and quality holds.